`.claude/settings.json` is a file in which Claude Code can hold shared project permission rules. Saving such rules there became possible in version 0.2.67 of Claude Code, Anthropic's agentic coding tool that runs in the terminal. The changelog's only item for that version reads: "Shared project permission rules can be saved in .claude/settings.json".